An engineer connects a ticket-sales assistant to a venue's MCP server and forwards one of its tool schemas to Claude with `strict: true`. The Claude API returns a 400 error mentioning `x-order`, a word the engineer never typed.

Strict tool use is part of structured outputs, which accept standard JSON Schema with some limitations. Most keywords outside JSON Schema return a 400 error that names the offending keyword. A custom `x-order` is one example, and OpenAPI's `nullable` is another. Such keywords typically come from one of four places:

- Pydantic's `json_schema_extra`
- Zod's `.meta()`
- ArkType's `.configure()`
- An MCP server's schema sent as a strict tool

Here the MCP server supplied it. Strict tools keep these keywords as they are, so the engineer removes `x-order` from the schema before sending the tool. Some rules and limits differ on Claude 5.5 and earlier models.